`gradle.lockfile` is the checked-in file to which every module of the anthropics/anthropic-sdk-java repository, and `buildSrc` as well, pins its resolved dependency graph. Locking runs in strict mode. As a result, the build fails if a configuration is resolved without matching lock state, which happens, for example, after adding a dependency or bumping a version in `gradle/libs.versions.toml`.